**Monitoring Code Review spend**

Code Review for Claude Code, which reviews GitHub pull requests on Team and Enterprise plans, offers two places to monitor spend. The Code Review analytics dashboard has a weekly cost chart. Admin settings has a per-repo average cost column, which sits in the repositories table and shows each repository's average cost per review based on recent activity.